**Checklist: sharing one keybindings file across Claude Code versions**

When a `~/.claude/keybindings.json` file is copied between machines that run different Claude Code versions, compare it against these points. In that file, a context is the part of the interface where a block of bindings applies.

**Does it mention `Doctor`?** Before v2.1.205, Claude Code had a `Doctor` context and a `doctor:fix` action for the `/doctor` diagnostics screen. Entries that name them apply to those earlier versions only.

**Does it rely on `chat:queueSubmit`?** This `Chat` action requires v2.1.247 or later and defaults to Ctrl+X Enter. It submits the message marked to wait its turn, which means Claude Code queues it while Claude is working and never interrupts the turn. An open suggestion does not hold it back: the draft is submitted even while an autocomplete suggestion is highlighted, which `chat:submit` does not do.

**Does it rely on `chat:sendNow`?** That action, which sends queued messages and the draft right away, requires v2.1.275 or later.

**Does it target the band above the prompt or a mod's pane?** Five contexts have similar names, and each depends on what holds keyboard focus:

| Context | What has keyboard focus |
| :- | :- |
| `AbovePrompt` | The band above the prompt, or a button in it |
| `AbovePromptInput` | An input field in the band or in a mod's pane |
| `AbovePromptSelect` | A select in the band or in a mod's pane |
| `Pane` | A pane drawn by a mod |
| `PaneField` | An input field or select in a mod's pane |